Recording a screen, camera and microphone and then adding that recording to a Motion piece is something an organization setting lets members do. When the setting changes, the Claude Compliance API logs it as an entry in the `updates` of a `ClaudeOrganizationSettingsUpdated` activity, available from `GET /v1/compliance/activities`. The entry may show the state before in `previous_value` and the state after in `current_value`, as booleans or null. Its schema name is `ArtifactMotionRecordEnabled`, and its `type` is `artifact_motion_record_enabled`.